A toy manufacturer's developer ran a removal script against the wrong prototype project in claude.ai, saw a 429, and relaxed, assuming that an error meant no change. Several sessions were missing afterward.

The script called Delete project in the Compliance API, which is available to Claude Enterprise organizations. On a project in the new projects experience, that call can stop partway. A 429, or a 503 with no error code, can be returned after some sessions have already been deleted. Those sessions stay deleted; the error does not roll them back.

Order the script accordingly. Export whatever must be kept before the first delete call: the project's sessions, its attachments, and the owner's chats. The session list can omit some older sessions that the delete can still remove. Treat a 429 or code-less 503 as an unfinished delete, not an untouched project.